The current git status, the staged and unstaged changes, and the current branch are the three pieces of repository state supplied before the task steps in a Claude Code command for committing, pushing and opening a pull request. A shell command provides each one, and the notation is an exclamation mark placed directly before the backticked command:

```markdown
!`git status`
!`git diff HEAD`
!`git branch --show-current`
```

The first covers the status, the second the diff and the third the branch. These lines form the "Context" section of commit-push-pr in the anthropics/claude-code repository.